A low-cost worker in a Claude Managed Agents (beta) roster, meaning an agent that a coordinator delegates to, should have a narrow definition. Its `system` prompt stays focused on a single kind of job, and its `tools` include only what that job needs. This Python SDK example turns the toolset off by default and enables five tools for read-only research:

```python
worker = client.beta.agents.create(
    name="Web researcher",
    model="claude-haiku-5-5",
    system="Answer exactly the question you are given. Search and read as much as you need, then report concise findings with a source URL or file path for every claim.",
    tools=[{
        "type": "agent_toolset_20260401",
        "default_config": {"enabled": False, "permission_policy": {"type": "auto"}},
        "configs": [{"name": n, "enabled": True} for n in ("read", "glob", "grep", "web_fetch", "web_search")],
    }],
)
```